**Is there a quick checklist in the Zoom plugin for Claude that I can run before digging into a broken Contact Center iOS integration?**

Yes. The partner-built Zoom plugin in Anthropic's GitHub repository anthropics/knowledge-work-plugins includes the "Contact Center iOS 5-Minute Preflight Runbook", stored at `skills/contact-center/ios/RUNBOOK.md` inside the plugin. It is meant to be worked through before deep debugging of a Zoom Contact Center integration on iOS. The runbook describes itself as an operational convention that is recommended, and it is not a required skill file. The skill's entrypoint remains `SKILL.md`, so the runbook sits beside that file as a preflight aid.